**Claude asked my bash tool to run something that sits waiting for keyboard input, and now the whole agent is frozen. What should my app have done?**

It should have enforced a deadline. With the bash tool (`bash_20250124`), the timeout belongs to your application, along with the shell process itself. A command that never completes blocks a persistent session forever, because the end-of-output marker your code waits for never arrives.

A complete implementation does three things when a command hangs: it times out, it kills the shell along with every process the shell started, and it restarts the session. Then tell Claude what happened by returning a `tool_result` with `is_error` set to `true` and content such as `"Error: command did not finish within 30 seconds"`.